**Can my `claude -p` script wait for the limit to reset and carry on? What about an API key?**

No to both. Claude Code offers the wait-and-continue feature for usage limits only while a saved claude.ai login is the active credential, and even then not everywhere. It isn't offered at all in these setups:

- **Background sessions and `-p` runs**, where the menu row for starting the wait isn't available.
- **API keys, cloud providers, and usage-based billing**, where usage is metered per request.
- **An LLM gateway without a saved claude.ai login.**

The feature is for interactive Claude Code sessions signed in with a claude.ai subscription.